Claude Opus 4.5, Claude Haiku 4.5 and Claude Sonnet 4.5 have matching counts for the tool use system prompt that the Claude API includes automatically with `tools`: 496 tokens when `tool_choice` is `auto` or `none`, 588 when it is `any` or `tool`. Claude Sonnet 4.5 is retired except on Amazon Bedrock (bedrock-runtime). The counts for Claude Opus 4.6 and Claude Sonnet 4.6 are one higher, at 497 and 589. Each figure assumes that the request provides at least one tool.